**From 1 to 24 operations per group**

One operation is the smallest count for any endpoint group, or tag, and two tags have it: SMS Consent and Shared Line Appearance. The top counts climb from 12 (Sites) through 13 (Auto Receptionists), 15 (Call Logs), 16 (Shared Line Group), 17 (both Common Areas and Call Queues) and 18 (Users) to 24 (Outbound Calling). These figures are for the Zoom Phone API, as listed in the `phone.md` reference of the Zoom plugin for Claude.